Deng keeps the books for several neighborhood shops and plans to have automations built through chat. He is going down a plugin's feature list with one question: is there anything for storing a secret value, looking it up later, seeing which ones exist, and removing one he no longer needs?

The plugin is CodeWords, which its Claude marketplace listing presents as building automations that connect to services such as Slack, Gmail, and Notion. It provides four tools for user secrets, and their names line up with his four actions:

- `set_user_secret` is named for setting a secret.
- `get_user_secret` is named for getting one.
- `list_user_secrets` is named for listing them, and it is the only one of the four with a plural ending.
- `delete_user_secret` is named for deleting one.

All four are among the tools on the CodeWords listing, where Deng can add the plugin with "Add to Claude."